**`.get()` in one branch, `.pop()` in the other: typo?**

*Reading Python preview code for Claude Managed Agents, I see `previews.get` for deltas but `previews.pop` for the full message. Should they match?*

The difference is deliberate. Here `previews` maps event IDs to in-progress snapshots. A delta extends a preview that stays open, so it reads the entry with `get`. The buffered `agent.message` is the record in Claude Managed Agents (beta), so it removes the entry with `pop`, replacing and closing the preview.

```python
# on event_delta
preview = accumulate_managed_agents_event(previews.get(event.event_id), event)

# on agent.message
preview = accumulate_managed_agents_event(previews.pop(event.id, None), event)
```

Either way, the text is read with `"".join(block.text for block in preview.content)`. In the delta branch, confirm that `preview` is not `None` first, then store it back under `event.event_id`.